"Size", "Location" and "Contact" are three of the columns in the XLSX prospect list that the lead-finder skill in Anthropic's Small Business plugin produces. The skill's output template says Size is given as employees, locations or revenue band. Location is the city and the distance from the business owner. Contact is a name and title, or the word "unknown".